"I already have every key permission, so why can't I link the key to our workspace?" asks an engineer at a warehouse-inventory software company. Her role on Claude Platform on AWS holds `RegisterKey`, `UpdateKey` and the other encryption key actions, and the AWS KMS key is registered.

Attaching a registered customer-managed encryption key (CMEK) to a workspace counts as a workspace operation, so the key actions are not what authorizes it. Her role needs `aws-external-anthropic:CreateWorkspace` or `aws-external-anthropic:UpdateWorkspace`. There is a second requirement on the AWS KMS side: the principal doing the attaching must also hold these permissions on that specific key:

```text
kms:DescribeKey
kms:Encrypt
kms:Decrypt
```

She adds `UpdateWorkspace` for the existing workspace and asks the key's owner for the three KMS permissions.